UI state, as defined by the UI State and Components Specification of the email-agent demo in anthropics/claude-agent-sdk-demos, is structured application data stored in a database and accessed via HTTP endpoints. When that data is updated, the change is broadcast over WebSocket to all connected clients. The React components that render the state in the chat interface then re-render automatically.